**Q: Our playbook assumes one jurisdiction, but this vendor's contract picks a different governing law. Will the commercial-legal review skill point that out?**

It is instructed to. The vendor-agreement-review skill in Anthropic's claude-for-legal commercial-legal plugin states that the playbook positions it applies reflect the jurisdiction recorded under `Governing law and venue` in `~/.claude/plugins/config/claude-for-legal/commercial-legal/CLAUDE.md`. Legal rules and enforceability vary materially from one jurisdiction to another, the skill notes, so when a deal implicates a different governing law or raises a choice-of-law question, Claude is told to flag that in the memo. The reason given is that "the analysis may not transfer as written."